**Searching the wrong portal for sign-in settings**

New hires in Victor's unit keep ending up in a different organization, and he also wants to check how staff sign in with their agency credentials. He owns his organization and has clicked through every tab of its admin portal without finding either setting.

They are not there. In Claude for Government, single sign-on and the SCIM provisioning connection are configured at the tenant level, so they are managed on the tenant portal's **Identity and access** page rather than in the organization admin portal. The routing rules that place people in an organization are managed on that same page, by tenant administrators.

Victor's misplaced hires point to the routing rules, so he should take the problem to a tenant administrator. His sign-in question also belongs with the tenant portal's Identity and access page.